### An extra row appearing under the status bar

When a message from Claude Code shows up one row beneath the custom status bar instead of next to it, lack of space can be the reason. Outside fullscreen rendering, the text printed by the `statusLine` script and Claude Code's notifications are placed on one row. If there is not enough room for both side by side, Claude Code relocates the notification to a row below the status line.